**`anthropic.Anthropic()` in a Kubernetes pod using Workload Identity Federation (Python)**

`anthropic.Anthropic()`, called with no arguments, creates the Python SDK client in a pod configured for Workload Identity Federation, where a projected service account token is exchanged for a Claude API access token. The client reads its federation settings from the pod's environment. This example sends one message to `claude-opus-5-6` and prints the first text block of the reply.

```python
import anthropic

# Reads ANTHROPIC_IDENTITY_TOKEN_FILE, ANTHROPIC_FEDERATION_RULE_ID,
# ANTHROPIC_ORGANIZATION_ID, ANTHROPIC_SERVICE_ACCOUNT_ID, and ANTHROPIC_WORKSPACE_ID
client = anthropic.Anthropic()

message = client.messages.create(
    model="claude-opus-5-6",
    max_tokens=1024,
    messages=[{"role": "user", "content": "Hello, Claude"}],
)
print(next(block.text for block in message.content if block.type == "text"))
```